Tomás works as a freelance data consultant, and no two of his clients store data in the same place. One runs Snowflake, another runs BigQuery, and a small nonprofit keeps everything in Postgres. Before adopting a new tool for use with Claude, he checks whether it can reach all of these systems.

The listing for Altimate Code, a plugin in the Claude marketplace, answers his question. The plugin delegates dbt and warehouse work to altimate-code, a specialized CLI (command-line) agent. The listing says that altimate-code offers connectivity to seven systems: Snowflake, BigQuery, Redshift, Databricks, Postgres, MySQL and DuckDB.

All three of Tomás's client systems appear among the seven. For a future client, he can compare that client's database against the same names. The listing counts this connectivity among the agent's 100+ purpose-built data tools, alongside SQL analysis and warehouse profiling.